The development coordinator at a small food bank keeps a note on her desktop that lists where donor records, budgets and program numbers are stored. She pastes it into Claude at the start of every task and is tired of doing so.

The Claude Academy tutorial "Claude for nonprofits in action: getting started" teaches a pattern for her situation: "Tell Claude where things live, once." She would ask Claude to learn where her organization keeps everything, answer its few quick rounds of questions, and connect any tool that Claude can't reach yet. Claude then saves a map of those locations to memory. The setup happens a single time, and later tasks draw on it. In the tutorial's example, a grant report comes due weeks afterward, and Claude goes straight to the right tools and drafts it.